**"Didn't it just read this manual?"**

An operations lead at a bicycle manufacturer sends the same assembly manual to Claude through Amazon Bedrock twice within a minute. She expects the second request to benefit from the first, since Claude has only just worked through the text. It shows no such benefit.

Without prompt caching, Claude throws away all the computational work it did on the input as soon as it finishes processing the request and sends back the response. The tokenized prompt, the embeddings created for each token, and the context added from surrounding text are all discarded. The second request starts from scratch.

Prompt caching changes this by storing that input work in a cache, where follow-up requests with the same content can read it. Such requests are cheaper and faster. The cache lives for 5 minutes, which covers her one-minute gap.